**One reconnect routine for two quiet disconnects**

Dispatchers at a towing company watch an agent's progress in a side panel. Since the upgrade of self-hosted Claude Managed Agents from 0.16.0 to 0.20.0, the panel sometimes freezes and no error is logged.

The panel reads the session's event stream, which gained two silent ways to close:

- Releases after 0.16.0 began closing a stream after 10 minutes without an event. The turn might still be running.
- Releases after 0.17.0 began closing a stream 1 minute after a single sign-on token expires. The turn continues.

Neither case sends the client an error, so an error handler never fires. When the stream closes, the panel should reconnect, first getting a fresh token if the old one expired. It then lists the session's past events to recover whatever happened during the gap.